"What exactly will end up in our storage, and which parts can we open?" The question comes from a chain of fitness studios about to supply its own cloud storage for a Claude-based workout-planning app.

On Claude Platform, a customer's own Enterprise Frontier Safeguards (EFS) bucket holds three kinds of data. Sealed Safety Data is the first: the app maker's prompts and instructions in the chain's traffic, stored encrypted, which the chain's team can't read. The other two are readable. Transcripts are readable copies of prompts and responses, and Safety Cases are what the chain's team reviews.

The app maker should tell its own engineers the same thing, because Transcripts and Safety Cases show part of the prompt and instruction text that is otherwise sealed. If the app maker needs those prompts kept from the chain, it should hold the bucket itself.